**Launch checklist for a Cloud Functions workload that federates to the Claude API**

Workload Identity Federation (WIF) lets a Google Cloud workload swap its Google-signed identity token for a Claude API access token. Work through these checks before sending traffic.

1. **The issuer uses discovery mode.** Google makes its OpenID Connect (OIDC) discovery document public, so the federation issuer registered with Anthropic needs only these values:

```json
{
  "name": "gcp",
  "issuer_url": "https://accounts.google.com",
  "jwks": { "type": "discovery" }
}
```

2. **The rule holds the right numeric ID.** The `sub` claim in the federation rule must be the unique ID of the Google service account attached to the function. Print it with this command, putting your account's email in place of the sample address:

```bash
gcloud iam service-accounts describe inference-worker@my-project.iam.gserviceaccount.com --format='value(uniqueId)'
```

3. **The real token carries the expected claims.** Run this from inside the workload to fetch a token from the metadata server and decode its payload:

```bash
curl -sS -H "Metadata-Flavor: Google" \
  "http://metadata.google.internal/computeMetadata/v1/instance/service-accounts/default/identity?audience=https://api.anthropic.com&format=full" \
 | jq -rR 'split(".")[1] | gsub("-";"+") | gsub("_";"/") | @base64d | fromjson'
```

In the output, `iss` should read `https://accounts.google.com`, the same string as the `issuer_url` in step 1. The `aud` value should be `https://api.anthropic.com`, and `email` should equal the address written in the rule.

4. **The exchange succeeds.** Send the identity token to `POST /v1/oauth/token`. A working setup answers with an `access_token` whose prefix is `sk-ant-oat01-`, along with `expires_in`, which is counted in seconds.

Teams that use Claude Models on Google Cloud (Anthropic managed) can skip the whole list, because they authenticate with Google Cloud credentials and do not need this setup.